Three retries, a factor of 2, a minimum timeout of 1000 and a maximum timeout of 10000 govern how the Zoom plugin's Recording Download Pipeline example repeats a failed recording download. In code these values appear as `retries: 3`, `factor: 2`, `minTimeout: 1000` and `maxTimeout: 10000`. Each retry is also logged with its attempt number and error message:

```javascript
onRetry: (error, attempt) => {
  console.log(`Retry attempt ${attempt}: ${error.message}`);
}
```

All five settings are options passed to the Node.js `async-retry` package inside the function `downloadWithRetry`.